A web developer named Jonas has been asked to add Claude to his company's booking app. He has a free afternoon now and a full training day or two next month, and he has never called the API.

Claude Academy has a developer course for each slot. "Claude Platform 101" fits the afternoon: 13 lessons and 1 quiz in 1.5 hours, teaching how to build on the Claude Platform from a first API call so that Claude can become part of a product. "Building with the Claude API" fits the longer stretch, with 67 lessons and 8 quizzes over 9 hours. It spans the full spectrum of working with Anthropic models through the Claude API: prompting, tool use, RAG (retrieval-augmented generation), agents, MCP (Model Context Protocol) and production patterns. Jonas will find both at academy.claude.com/all.